**Briefing: Cogent's Reported Results with Claude**

**Company.** Cogent is a North American cybersecurity startup that describes itself as an applied AI lab. Its agents, built on the Claude Platform, serve Fortune 1000 enterprises by automating the investigation, prioritization and remediation of vulnerabilities. Its emphasis is on fixing vulnerabilities, in a field where many tools emphasize finding them.

**Models.** Cogent selected Claude Opus and Haiku models for production deployment after testing multiple model providers on internal security-focused benchmarks. Performance on complex, multi-step agentic workflows decided the choice. In Cogent's evaluation, Claude kept coherence and followed instructions through workflows of 10-15 sequential tool calls where alternatives lost context. The case study does not give version numbers for these models.

**Results.** All figures below come from the Cogent case study on claude.com.

- Critical vulnerabilities remained open for 97% less time, with remediation cycles compressed from days or weeks to minutes.
- Response time to zero-day vulnerabilities fell to 30 minutes, from days of manual investigation and coordination.
- Average investigation time dropped from days to minutes.
- Vulnerability noise requiring human review fell by 90%.
- More than 40 hours per month were reclaimed from manual reporting. The case study's summary gives this figure per enterprise customer, while its results passage gives it for individual analysts.

**Internal use.** Claude is also part of how Cogent builds its own product. The team developed an AI-driven software development lifecycle in which Claude takes part in engineering workflows from specification through implementation and review. The case study says that smaller teams can now move faster and maintain the high security standards that Cogent's enterprise customers require.